The decision about which persistent memory a Claude Managed Agents session gets has to be made before the session exists. Memory stores (public beta), which hold text files that carry over between sessions, attach at session create time only. Calling `sessions.resources.add()` afterward is no alternative, since that method does not accept `memory_store`. The place to declare a store is the `resources[]` array passed when creating the session, the same array that holds `file` and `github_repository` resources.